**Q: Why would anyone touch a tool's result after the tool has already returned it?**

There are two reasons when you use the tool runner, the beta helper in Claude's SDKs that executes tools and sends their results back automatically. One is to transform the output before Claude reads it. The other is to attach metadata: adding `cache_control` with the value `{"type": "ephemeral"}` enables prompt caching on that tool result.

Support varies by language. The Python and TypeScript runners hand you the result to edit. The C# runner does not currently support modifying a result before it is appended. In Go, the outer `tool_result` block is out of reach, although a handler can set `cache_control` on the inner content blocks it returns.